**Decision guide: pairing generators and predictors in Binder Gauntlet**

A Binder Gauntlet campaign (from Anthropic's `anthropics/life-sciences` repository) uses two kinds of tool. Generators propose binder backbones in step 1. Structure predictors refold each candidate with its target in step 3. The step catalogue, `steps.md`, constrains how they are combined.

**Which generators?** Use at least two different ones over the campaign. The examples given are RFdiffusion or a successor, BindCraft, PXDesign, BoltzGen, Proteina-Complexa, the ESM cookbook's gradient-guided design through ESMFold2, or another installed open generator. If a generator also designs the sequence, step 2 (sequence design) becomes a redesign for that batch or is skipped.

**Does the generator optimise against a predictor?** If it tunes each design against one, that predictor is part of your objective. The catalogue names three cases:

| Generator | Predictor inside its objective |
|---|---|
| BindCraft | AlphaFold2-multimer |
| ESM cookbook recipe | ESMFold2 |
| mosaic | Boltz-2 |

Such a predictor must not be counted as an independent check on that generator's designs. The one held back for step 6, the final pass, should be a different predictor.

**Which predictors for step 3?** Pick two or three that see the problem differently, from whichever of ESMFold2, Protenix, AlphaFold2-multimer (through ColabFold), Boltz-2 and Chai-1 are installed, and reserve one more for step 6. Every candidate is predicted as a two-chain complex with the target, in one run per predictor per batch, with models and confidence files going to `predictions/<predictor>/<batch>/`.

**What does the hardware allow?** Alignment-based and diffusion-based predictors are the ones that call for larger cards and more host memory.

As an illustration, a campaign with BindCraft designs would not treat AlphaFold2-multimer scores as independent evidence for them, and would hold out some other installed predictor, such as Chai-1, for the final pass.